**Q: Isn't `inference_geo` an Opus-only feature? We run mostly Sonnet and Haiku on the Claude API.**

No, support follows the model generation: the parameter works on Claude 4.6 and later models, across several families. The supported IDs are:

- **Opus:** `claude-opus-4-6`, `claude-opus-4-7`, `claude-opus-4-8`, `claude-opus-5`, `claude-opus-5-5`, `claude-opus-5-6`
- **Sonnet:** `claude-sonnet-4-6`, `claude-sonnet-5`, `claude-sonnet-5-5`, `claude-sonnet-5-6`
- **Haiku:** `claude-haiku-5-5`
- **Fable:** `claude-fable-5`, `claude-fable-5-1`, `claude-fable-5-2`
- **Mythos:** `claude-mythos-preview`, `claude-mythos-5`, `claude-mythos-5-1`, `claude-mythos-5-2`

For your workload, four Sonnet versions and one Haiku version accept the parameter, which chooses where model inference runs (`"global"` or `"us"`). If any of your traffic still goes to a model earlier than Claude 4.6, leave `inference_geo` off those requests, because including it returns a 400 error.